When typos in the Claude Code input box go unmarked, the cause could be a missing checker program, repeated failures or slow answers, and the session's debug log shows which one occurred. Launch `claude --debug` while spell checking is enabled, then type any word into the prompt. The log is written to `~/.claude/debug/<session-id>.txt`. Look there for a line that reports either the program that was launched or the candidates that couldn't be found, followed by lines that say why it stopped. All of these entries carry the `[spellcheck]` label.